**I've worked with the usage and cost endpoints in Claude Enterprise before. My understanding is that the Claude for Government analytics API exposes the same ones. Is that correct?**

That is correct. The Analytics API in Claude for Government offers the same usage and cost endpoints as Claude Enterprise, according to Anthropic's Claude changelog entry of Dec 17, 2026. The statement covers the usage and cost endpoints specifically, so the endpoints you know for those two kinds of data are the ones on offer. The Claude for Government Analytics API is in beta. It exists to bring usage and cost into an organization's own tools, and an admin can turn it on under Settings > Config.